**Do I need a buffer string to assemble Claude's answer while it streams into my app, or can I just display what comes in?**

Display what comes in. With Claude for Foundation Models, the beta Swift package for Apple's Foundation Models framework (OS 27 betas), `streamResponse(to:)` yields cumulative snapshots. Each element's `content` already holds everything generated up to that moment, not only the newest piece (a delta).

```swift
let stream = session.streamResponse(to: "Describe how tides work.")
for try await partial in stream {
  print(partial.content)
}
```

In a user interface, overwrite the displayed text with `partial.content` on each pass through the loop. Concatenating the elements would repeat earlier text, so a buffer is unnecessary and would give the wrong result.